**Depth and shape advice in slack-gif-creator**

The slack-gif-creator skill in Anthropic's anthropics/skills repository lists ways to make Slack GIF graphics richer. For visual depth, it advises gradient backgrounds made with `create_gradient_background` and layering several shapes, for example a star with a smaller star inside. For more interesting shapes, it says to add highlights, rings or patterns to a plain circle, to give stars glows by drawing larger, semi-transparent versions behind them, and to combine shapes such as stars with sparkles or circles with rings.